During virtual conferences on Zoom, Tomás runs a Windows app that keeps speakers on schedule. He would like it to tell the current speaker that two minutes remain, without posting the reminder to the entire audience.

The `sendPrivateMessage` function in the Zoom plugin's Windows Meeting SDK chat example, found in Anthropic's knowledge-work-plugins repository, covers this case. It differs from a message to everyone in two calls on the message builder, an `IChatMsgInfoBuilder`. The recipient's user ID, an `unsigned int`, goes to `SetReceiver(userId)` in place of 0, and the message type is `SDKChatMessageType_To_Individual`, which marks a private message.

```cpp
void sendPrivateMessage(unsigned int userId, const wchar_t* message) {
    if (!g_chatController) return;

    IChatMsgInfoBuilder* builder = g_chatController->GetChatMessageBuilder();
    if (!builder) return;

    builder->SetContent(message);
    builder->SetReceiver(userId);  // Specific user ID
    builder->SetMessageType(SDKChatMessageType_To_Individual);

    IChatMsgInfo* msgInfo = builder->Build();
    if (msgInfo) {
        g_chatController->SendChatMsgTo(msgInfo);
    }
}
```